**My understanding is that the AfterShip Post-Purchase plugin for Claude only covers shipment tracking, so I can't see refunds or returns in it. Correct?**

That is mistaken, because the AfterShip Post-Purchase plugin covers returns too. By chatting with Claude, you can review return and RMA details from your connected AfterShip data, where an RMA is the authorization record for a return. Those details include refund progress, shipping status, the items returned, and outcomes. For a given return, you could ask Claude how far along the refund is, what the shipping status shows, which items came back, and how the return ended.